Ask Claude to produce both a WAV clip and a PDF summary with the code execution tool on the Claude API, then download both through the Files API: the audio file carries a signature and the PDF does not. Signing covers supported media formats, which include PNG, JPEG, GIF, WebP, TIFF, HEIC, AVIF, and SVG images, MP4 and MOV video, and MP3, WAV, FLAC, and M4A audio. It skips text files, PDFs, and office documents because they are unsupported for signing. The signature is a C2PA Content Credential.